**`allowed_domains` must fit inside `allowed_hosts`**

`allowed_domains` on an enabled web tool is checked against `allowed_hosts` when the Claude Managed Agents (beta) environment uses `limited` networking. An entry outside `allowed_hosts` makes session creation fail with a 400 error, and a session update that adds such an entry fails the same way. Deployments are the exception. A session that a deployment starts, whether on schedule or by manual run, is created anyway, and the tool returns nothing from hosts that `allowed_hosts` omits.